**Exposing a push-only upstream as an MCP event type**

Many upstream systems only push: data arrives over a webhook, a WebSocket, a message bus or something similar, and no change feed can be queried by cursor. The author of a Model Context Protocol (MCP) server then has no meaningful check function to write and leaves it out. Polling clients are still served, because the SDK backs poll with a ring buffer fed by `server.emit()`. SEP-3415 (Events Extension, 2026-10-05) marks these types, in non-normative Python guidance, with `emit_only=True`.

```python
@server.event(
    name="incident.created",
    description="Fires when a new PagerDuty incident is created",
    emit_only=True,  # no check function; poll is served from the SDK ring buffer
    input_schema={ ... },
    payload_schema={ ... },
)
class IncidentCreated:
    pass

async def on_pagerduty_webhook(payload):
    server.emit(Event(name="incident.created", data={...}))
```